**Where `availableModels` and the default `model` go in the console**

An organization that set the available Claude Code models with `availableModels` and chose a default with `model` needs a new place for both after moving to the Enterprise Admin Console. The models are entered as a list, with the default one at the top. That field is the **Model list**. It sits on the same page where the admin confirms the provider, region, project or resource, base URL, and custom request headers, which is the **Connection** page.